**Q: My understanding is that in the claude-for-legal employment plugin, the list of places we have staff is what decides the state-specific supplements. Right? And where does risk posture come in?**

That's right. In the practice profile of Anthropic's employment-legal plugin, the setting is called the jurisdictional footprint. It records the states and countries where employees work, whether the company is single-state or multi-state, and any upcoming expansion, and it drives the state-specific supplement logic.

Risk posture is a separate setting with three possible levels: conservative, middle or aggressive. The level you pick shapes how three things get flagged: termination risk, restrictive covenant enforceability and leave accommodation. Both settings can be changed with `/employment-legal:customize` once the profile exists.